**Specification: lint rules for Claude Messages API request files**

A team stores request bodies in a repository and wants a linter. These rules define what it accepts and what it flags.

**Rule 1: recognize model IDs exactly.** The linter knows `claude-opus-5-6`, `claude-fable-5-2`, `claude-sonnet-5-6` and `claude-haiku-5-5`, which are Claude Opus 5.6, Fable 5.2, Sonnet 5.6 and Haiku 5.5. It labels `claude-opus-5-5`, `claude-sonnet-5-5` and `claude-haiku-4-5-20251001` as previous models. The pattern must allow the date suffix in the Claude Haiku 4.5 ID.

**Rule 2: note retention requirements.** Among those seven models, a 30-day data retention requirement applies only to Claude Opus 5.6 and Claude Fable 5.2, and some organizations qualify for zero data retention (ZDR) on them instead. The linter reminds ZDR customers and cloud platform users to check the model-specific requirements, since an unmet requirement produces a 400 error.

**Rule 3: flag old models by platform.** For Anthropic-operated platforms, Claude Opus 4.5 draws a warning as deprecated. Claude Sonnet 4.5 draws an error as retired, because every request to a retired model fails. Partner-operated platforms set their own retirement schedules. The message adds that the recommended replacements for both models don't accept a prefill (an `assistant` message placed last in `messages`), so such requests need an alternative when they move.

**Rule 4: allow both `content` forms in requests.** These are equally valid:

```json
{"role": "user", "content": "Hello, Claude"}
{"role": "user", "content": [{"type": "text", "text": "Hello, Claude"}]}
```

**Rule 5: check saved response fixtures.** A fixture has `content` as an array of blocks, along with `id`, `type`, `role`, `model`, `stop_reason`, `stop_sequence` and `usage`.